Zanele, a front-end developer, works in VS Code and used to see a banner whenever her session could be followed from the web. After an update the banner is gone, and she is unsure how to tell whether the feature is on.

In Claude Code 2.1.251, the VS Code extension changed the Remote Control banner to a footer pill, a small indicator in the footer. The pill is shown while Remote Control is on or has failed, so its presence can mean either state. It opens the session on claude.ai/code.

To turn Remote Control on or off, Zanele runs:

```
/remote-control
```

Once it is on, she looks for the pill in the footer and uses it to open the same session on claude.ai/code.